`mcp-setup` is the skill in Deque's Axe Accessibility plugin that deals with getting the Axe MCP Server ready. The Claude marketplace listing says it should be used when the user asks to "set up Axe MCP", "configure the Axe MCP Server", "install axe accessibility tooling", "connect Axe MCP" or "authenticate axe". The server in question is included in the plugin and runs on the user's computer.